`CLAUDE_CODE_DISABLE_ALTERNATE_SCREEN=1` is an environment variable that forces Claude Code to use its classic renderer, whatever the saved `tui` setting says. A `tui` setting that selects fullscreen rendering, the research preview mode drawn on the terminal's alternate screen buffer, is overridden. Background sessions opened from agent view or with `claude attach` are the exception: the variable doesn't apply to them, and they stay fullscreen.

```bash
CLAUDE_CODE_DISABLE_ALTERNATE_SCREEN=1 claude
```